The analysis feature of the merchant agent in anthropics/commerce-agents, the Claude-based agent for back-office staff, involves a delegate with its own prompt and tools. Beside those sit `check_analysis_sql` and `cap_analysis_table`, along with a metrics payload derived from an `AnalysisResult`. Taken together, these pieces form the contract of the `run_analysis` tool, and the `merchant_agent` package keeps that contract in the module `analysis.py`.